To find which trigger attempts of a cron-scheduled agent failed in the Claude Managed Agents beta, query the deployment's run history and add `has_error=true`, which keeps only the failures. Without that filter, the response is not narrowed to failed runs. Results arrive in pages. The endpoint is `GET /v1/deployment_runs?deployment_id=...`, and the operation is named ListDeploymentRuns.